Four stages make up a streamed Claude Messages API response read over raw HTTP. The message opens once, its content blocks stream, top-level changes to the message are reported, and the message ends once. The server-sent events for those stages are `message_start`; then, per block, `content_block_start`, potentially multiple `content_block_delta` events and `content_block_stop`; then at least one `message_delta`; and finally `message_stop`. Any `ping` events fall outside this sequence and might show up along the way.